A production supervisor sees a request whose stated dimensions exceed anything the shop can machine. He does not want anyone writing the buyer a list of questions about it.

Step 3 of the `rfq-to-quote` skill in the Claude for Manufacturing plugin checks the request against the plant's constraints. A hard disqualifier stops the sequence there with a no-bid recommendation and its specific reason, before the customer is asked anything. The skill's reasoning is that "There is no point asking five questions about a part the plant cannot make."

Two limits apply. The stop affects the sequence and not the inquiry: the estimator can override and proceed, and the inquiry stays open. Also, only violations determinable from stated facts qualify. Had the dimensions been missing, the concern would become a scoring input for the step 5 bid/no-bid and would not stop anything.